**`aia-generation` when no assessment is required**

The `aia-generation` skill in Anthropic's ai-governance-legal plugin begins with Step 0, a check of whether an AI impact assessment is needed. When none of its five standing checks apply and the company's house trigger is not met, Claude is told to respond: "Doesn't look like this needs a full impact assessment. Here's a one-paragraph record for the file explaining why — in case anyone asks later."